# How Code Review examines a pull request

Code Review is a Claude feature for organizations on Team and Enterprise plans. It has Claude review the pull requests in GitHub repositories. Several agents read each change together with the code around it, searching for problems such as logic errors, security vulnerabilities, and broken edge cases.

## The four stages

Every review runs on Anthropic infrastructure and moves through the same sequence:

1. **Find.** Several agents work in parallel, examining the diff and the surrounding code.
2. **Verify.** A verification step tests the candidate findings against the code and discards false positives.
3. **Rank.** Duplicates among the remaining findings are removed, and the rest are ordered by severity.
4. **Post.** The results are published on the pull request.

## What the agents look for

Correctness is the default focus, which means bugs that would break production. A team that wants Code Review to flag different things adds guidance files to the repository, named `REVIEW.md` and `CLAUDE.md`.

## Which models do the work

Code Review selects the Claude models that its reviews run on, and the admin settings contain no model choice. The control for thoroughness is the review level, a setting with three values: Quick, Standard, and Deep. Changing the level makes reviews lighter or more thorough, and a more thorough review costs more.

## Limits

The review is performed by AI, so it may miss bugs, security vulnerabilities, or other issues. A pull request that comes back with no findings has not been shown to be error-free or secure.